A dependency with no identifiable license does not get the benefit of the doubt: it is flagged "needs review," and permissive is never its default. Unknown is one of six classes a package can land in, alongside permissive, weak copyleft, strong copyleft, public domain and non-OSI. Anthropic sets out this classification scheme for Claude in the `oss-review` skill, part of the `ip-legal` plugin in the claude-for-legal GitHub repository.